**The resources that the Claude Platform WIF Admin API manages**

*Saw "WIF Admin" among the Claude Platform admin features. Is that where I invite human users?*

No, inviting people falls under the Admin API's member, invite and key management, described at `https://platform.claude.com/docs/en/manage-claude/admin-api.md`. The WIF Admin API, another part of organization management on Claude Platform, manages three kinds of resources: service accounts, federation issuers and federation rules. Turn to it when your task involves one of those three, for example managing a federation issuer or a federation rule for your organization. The management of all three is documented at `https://platform.claude.com/docs/en/manage-claude/wif-admin-api.md`.